For Zoom to deliver webhook events, the receiving endpoint has to be public, served over HTTPS and reachable from Zoom, and any reverse proxy has to route to the correct service path. These two conditions make up the endpoint reachability check, which opens the Webhooks 5-Minute Preflight Runbook of the partner-built Zoom plugin in Anthropic's knowledge-work-plugins GitHub repository.